A trivia night company is reviving its question generator and finds three saved presets, labeled "Claude Instant," "Claude 2.1," and "Claude Sonnet 3." The developer needs to know which ones have a future before building the new host screen around them.

None is a sound base. The Claude 1 and Instant models were retired from the Claude API on November 6, 2024, so the first preset names a retired model. On January 21, 2025, Anthropic announced the deprecation of Claude 2, Claude 2.1, and Claude Sonnet 3, which covers the other two presets. Claude 1 shows the sequence these notices can follow: its deprecation was announced on September 4, 2024, and retirement came two months later. The developer should replace all three, and can use the Models API to query which models are available.